# Code review: a two-step Claude Code script that expects a rule to disappear

The submitted shell script runs Claude Code twice in print mode (`-p`, which answers a query and exits):

```bash
claude -p --append-system-prompt "Always reply in French" "Summarize README.md"
claude -c -p "Check for type errors"
```

The author's description says that the second step runs without the French rule because it has no `--append-system-prompt` flag.

**Comment 1: the rule carries over.** The `-c` flag (`--continue`) returns to the conversation that the first command created. By default, all requests in a conversation use the system prompt recorded at its first request until compaction happens, and reopening it with `--continue` or `--resume` doesn't change that. Leaving the flag off the second line therefore removes nothing yet. The French instruction remains until the conversation is compacted or a new conversation starts.

**Comment 2: suggested changes.** If the second step doesn't need the first step's history, make it a new conversation. If it does, have the prompt rebuilt on every request (v2.1.257 or later):

```bash
# New conversation
claude -p "Check for type errors"

# Same conversation, prompt rebuilt
claude -c -p "Check for type errors" --system-prompt-snapshot off
```

**Comment 3: check the environment.** Comment 1 assumes that recording is active. If the script's environment sets `CLAUDE_CODE_SIMPLE=1`, or someone adds `--bare`, Claude Code starts in bare mode. Outside of cloud sessions, bare mode keeps recording off unless the command includes `--system-prompt-snapshot on`. Versions before v2.1.265 also turned recording off whenever a system prompt flag was passed without that option.